**Confirming that an answer came from an MCP server**

An answer in a Claude Code session might have come from what Claude already knows or from an MCP (Model Context Protocol) server you connected for extra tools. Start by approving the permission request, if Claude Code shows one on Claude's first call to the server. Then look at the tool call in Claude's output. The evidence that the server was used is the label on that call, which is the server name you chose in `claude mcp add`.